**`invalid_grant` on a refresh in Linked billing**

`invalid_grant` returned by a token refresh is one reason to link a customer again in Linked billing, part of Claude Platform OAuth (beta). It concerns connections that have a refresh token, which they have when the customer approved `offline_access`. A failed refresh that made you stop refreshing the customer is a reason too. In both cases, first rule out a suspension and a cause on your side.